If tool discovery should run on natural language queries and not on regex patterns, the Claude API has a search variant for that. Choosing it does not narrow model support, since Claude 4.5 and later models can use either form of the tool search tool, the feature that finds tool definitions and loads them on demand. The natural-language form is the BM25 variant, added to `tools` in Python like this:

```python
{"type": "tool_search_tool_bm25_20251119", "name": "tool_search_tool_bm25"}
```